After a legal database search on a possible statutory override comes back nearly empty, a junior counsel reviewing a subscription agreement needs to decide what to try next.

The saas-msa-review skill in Anthropic's claude-for-legal commercial-legal plugin scripts what Claude says when research coverage is thin:

> "The search returned [N] results from [tool]. Coverage appears thin for [jurisdiction / rule]. Options: (1) broaden the search query, (2) try a different research tool, (3) search the web — results will be tagged `[web search — verify]` and should be checked against a primary source before relying, or (4) flag as unverified and stop. Which would you like?"

Claude waits for her choice instead of picking a fallback itself, because a lawyer decides whether to accept lower-confidence sources. If she chooses the web, the results should be checked against a primary source before anyone relies on them.